An IT administrator at a design agency keeps an inventory of every add-on his colleagues ask to use with Claude. The finance manager has requested one that helps with software buying, and the administrator needs to record exactly which tools it comes with.

The request is for Vendr Software Pricing Tools, a plugin in the Claude marketplace on claude.com that offers Vendr software pricing insights. It supplies them as Model Context Protocol (MCP) tools, and its listing names three:

- `searchCompaniesAndProducts`
- `getCustomPriceEstimate`
- `getNegotiationInsights`

He copies those three identifiers into his inventory, spelled as the listing spells them. For the purpose column, he uses the listing's own description of the plugin: "Get price estimates, company information, and product catalog data." His entry for Vendr Software Pricing Tools therefore shows three tools under one plugin.